**Can `event_deltas[]` preview any event type on a thread stream? And can I ask for more than one?**

More than one, yes; any type, no. On the Claude API's beta Stream Session Thread Events endpoint (`GET /v1/sessions/{session_id}/threads/{thread_id}/stream`), `event_deltas[]` names the event types that you want previewed while they are being produced. It allows exactly two values, `"agent.message"` and `"agent.thinking"`. The parameter takes one or more types and may be repeated, so a request for both carries this query string:

```
?event_deltas[]=agent.message&event_deltas[]=agent.thinking
```

The server sends previews only for the types you requested. A connection that lists just `agent.message` gets no `agent.thinking` preview, and the reverse also holds.